An analyst at a small wealth management firm spent most mornings working with U.S. bonds and wanted to bring that data into her work with Claude. She wondered whether the Claude marketplace had anything built for her corner of finance.

The marketplace lists a plugin called ICE Data Services, described as a way to "Analyze U.S. fixed income trade and reference data." Fixed income here means bonds. Trade data covers the transactions themselves, both real-time and historical, and reference data covers facts about a bond such as its coupon details and maturity date. Her job involves both kinds, which makes the plugin a match. The listing sits at claude.com/marketplace/plugins/ice-data-services, and its "Add to Claude" link opens in a new tab.